To see what a report from the Chief of Staff agent example in the Claude Agent SDK recipes looks like, a developer can read a sample Q2 2024 financial forecast. Its subject, TechStart Inc, is an invented company, and its cash, burn and revenue numbers are sample data only. Anthropic keeps this sample in the claude-cookbooks repository on GitHub, inside the example's `output_reports` folder, at the path `claude_agent_sdk/chief_of_staff_agent/output_reports/Q2_2024_Financial_Forecast.md`.